# Parent-session data inside a subagent's stop event

Not every field that a hook receives when a Claude Code subagent finishes describes that subagent. Two arrays describe the parent session instead, so a script shouldn't read their entries as scoped to the subagent. They are `background_tasks` and `session_crons`, which appear in `SubagentStop` input and match the arrays of those names that Claude Code passes to Stop hooks.